Jonas is writing a client that shows users what data a travel server offers. His browser panel lists a few fixed items, yet the flight search address that takes an origin and destination never appears. The cause is that the Model Context Protocol (MCP) uses two separate methods for discovering resources, the read-only data a server provides as context.

`resources/list` lists available direct resources, which are fixed URIs such as `calendar://events/2027-06`, and returns an array of resource descriptors. `resources/templates/list` discovers resource templates, which are parameterized URIs such as `travel://flights/{origin}/{destination}`, and returns an array of resource template definitions.

Jonas was calling only the first method. Once his client also sends `resources/templates/list`, the panel can show both the fixed resources and the templates.